**Q: I'm new to agents. I'd love a running log of every time my Claude Agent SDK agent writes or changes a report. Is there a worked example I can copy?**

Yes. The Claude Cookbook's chief of staff agent, a Python example published September 12, 2025, does this with a hook, which is a script that executes automatically and deterministically. It uses the PostToolUse event, so the script runs after a Write or Edit tool call completes. Whenever the agent creates or changes a report in `chief_of_staff_agent/output_reports/`, the hook logs it in `chief_of_staff_agent/audit/report_history.json`. The configuration sits in `.claude/settings.local.json`:

```json
"hooks": {
  "PostToolUse": [
    {
      "matcher": "Write",
      "hooks": [{"type": "command", "command": "$CLAUDE_PROJECT_DIR/.claude/hooks/report-tracker.py"}]
    },
    {
      "matcher": "Edit",
      "hooks": [{"type": "command", "command": "$CLAUDE_PROJECT_DIR/.claude/hooks/report-tracker.py"}]
    }
  ]
}
```

The example passes `setting_sources=["project", "local"]` so that this file is loaded.